Claude Enterprise is the only kind of organization with access to the Compliance API session endpoints, which let compliance reviewers read session transcripts. Eight sources of sessions are covered: Cowork, Claude Code, Claude Science, Claude for Microsoft 365, the Claude add-ins for Google Docs, Google Sheets, and Google Slides, Claude in Chrome, Claude Tag, and the new projects experience. Coverage of some of them is in beta.